The connector URL for a Claude Enterprise MCP tunnel has two parts to verify: its subdomain and its path. The subdomain must match a route in each install, and on Docker Compose it must also appear under `servers` in `config/tunnel-client.yaml`. The path must include your MCP server's path, such as `/mcp`. A request for an unknown name doesn't reach the proxy, so when the subdomain doesn't match, correct the URL or add the route.